`idle release held` is the log message a Claude Code self-hosted runner writes when a session's idle time runs out and a `--hold-idle-file` hold keeps the session. If the message doesn't appear, read the `watchdog config` line that the runner logs at startup. Its `leftover-hold=` value shows the file and the cap, or the reason nothing is held. The flag requires Claude Code v2.1.311 or later, and self-hosted environments are in public beta on Team and Enterprise plans.